Slides on renewable energy can be requested from a Python program in a single Claude Messages API call. The user message states the topic, `tools` provides the mandatory code execution tool, and `container` lists the Agent Skill to use. Here that Skill, one of Anthropic's pre-built folders of instructions, scripts, and resources, is `pptx` at version `latest`, used with `claude-opus-5-6`.

```python
client = anthropic.Anthropic()

response = client.messages.create(
    model="claude-opus-5-6",
    max_tokens=4096,
    container={
        "skills": [{"type": "anthropic", "skill_id": "pptx", "version": "latest"}]
    },
    messages=[
        {"role": "user", "content": "Create a presentation about renewable energy"}
    ],
    tools=[{"type": "code_execution_20250825", "name": "code_execution"}],
)
```